To keep threads in Claude Code Projects (public beta) from guessing around a missing secret or merging without permission, write the limits down:

```text
- If you can't reach something you need, such as a repository, a secret, an API, or a connector, say exactly what's missing in your first message and stop. Don't substitute, mock, or guess.
- Don't merge, force-push, or change CI configuration without asking me in the thread.
```

Rules like these go in the project instructions, alongside the project's purpose, its repositories, starting branch and pull request naming, and the checks, such as `make test` and `make lint`, that a thread runs before finishing.